Locking, versioning and partitioning are the known engineering fixes for duplicate work and concurrent writes when agents use one common store, according to Anthropic's April 2026 post on multi-agent coordination. The need arises because agents lacking explicit coordination can repeat each other's efforts or head in contradictory directions. Behavior in such a system comes out of how the agents interact instead of a top-down plan, so results are harder to predict. These are weaknesses of the coordinator-free pattern called shared state.